**We tried a beta our org isn't enrolled in and expected Forbidden, but the Claude API said 400. Bug?**

That's the intended behavior. A beta header your organization is not enabled for produces a 400 `invalid_request_error`, not a 403. The message is the same one you'd get for a beta value that doesn't exist:

```
Unexpected value(s) `<value>` for the `anthropic-beta` header.
```

Model access works in a similar way. A model your organization cannot use normally returns a 404 `not_found_error` rather than a 403. So two situations that sound like permission problems, a missing beta and an unavailable model, usually never reach a 403 branch in your code. Handle the 400 and the 404 with those causes in mind.